Priya works at a tutoring company and has been asked to build a helper that joins online lessons on Zoom. She has seen three different credentials mentioned and wants one place that explains them.

Anthropic's knowledge-work-plugins repository on GitHub holds a Zoom plugin under `partner-built/zoom-plugin`. It is a Claude plugin for planning, building and debugging Zoom integrations, and it is installed as a local Claude plugin from that directory. Its `meeting-sdk` skill includes a bot authentication reference at `skills/meeting-sdk/references/bot-authentication.md`.

That file covers the three tokens a meeting bot deals with. The JWT signature authenticates the app to Zoom's Meeting SDK, the ZAK token authenticates it as a Zoom user, and the OBF token joins external meetings with user attribution. The file's stated aim is to clear up the confusion between these three.